# Worked example: following an image search on a Claude Team plan

Priya designs packaging at a small studio that uses Claude on a Team plan. No one at the studio has changed the defaults. She writes Claude a few sentences about a tea brand she is working on and asks to see pictures of Art Deco lettering. Here is what happens to the data at each stage.

**Availability.** Image search results, like maps, are enabled by default on Team plans, so the feature is already on for Priya. While it is active, some data is shared with third-party services.

**The search.** Bing Image Search powers Claude's image results. Priya's prompt, the message she typed with its description of the tea brand, is not sent to Bing. Claude transforms her query into a generic search request, and Bing receives that request in place of her words.

**The click.** One result catches her eye, and she clicks the URL associated with the image. That action sends a further piece of information to Bing: anonymized click data. This transfer depends on the click, so it is an addition to the generic search request and not a part of the search itself.

**The governing policy.** Both the generic request and the anonymized click data are data sent to Bing, which makes them subject to Microsoft's privacy policy.

| Item | Sent to Bing? |
|---|---|
| Priya's prompt | No |
| Generic search request made by Claude | Yes |
| Anonymized click data | Yes, if she clicks a URL associated with an image |